**Sheets in the close packet workbook**

The close packet workbook is the xlsx file that the month-end-prep skill of Anthropic's small-business plugin produces alongside a one-page PDF summary. It has three standard sheets, in this order: P&L, Reconciliation and Action Items. A fourth sheet named Payroll is conditional. It is added only when a payroll connector is connected, so a business without one gets the three-sheet version.